**One value, two meanings for a running call**

Consider a `run_tests` call made through the Claude Messages API with async tools. The application answers it immediately to mark it as running, and a few minutes later sends partial output for the same call. Whatever code writes these results into `messages` must know which is the first running result and which is the progress update. A comparison of `status` won't settle it, since both blocks say `"running"`. In the sample Python async tool loop, the function that needs another way to distinguish them is `add_results`.